After reading a plugin's hook script, Hamza Silva decided he didn't want it anywhere near his repositories. He had three Claude Code terminals open and wanted the plugin gone from all of them.

The removal runs in the shell with `claude plugin uninstall <plugin>`, using the same `--scope` the plugin was installed at. Adding `--prune` also removes auto-installed dependencies that no remaining plugin needs:

```bash
claude plugin uninstall <plugin> --scope <scope it was installed at> --prune
```

The command alone doesn't clear those three terminals. Open Claude Code sessions still run the plugin after the uninstall, so Hamza has to restart each one before the plugin's code stops running there.